**How do I spot a new latency lever?**

*We've tried the usual speed fixes on Claude Platform. When I read the release notes, how do I tell whether something new is worth testing for latency?*

Ask whether the feature, model or setting could mean any of these five things:

- fewer calls
- a shorter time to first token (TTFT)
- fewer output tokens
- faster output
- less time spent outside the model

One match makes it a candidate. The pages to scan are the release notes and the features overview. In the release notes, read the entries dated since the release of the model your code runs now. A candidate is still unproven, so read its own documentation page and test it against your eval.